**Making Raiser's Edge NXT available to a team in Claude**

An organization owner who wants the team to work with Raiser's Edge NXT data in Claude starts in the connectors directory. Searching there for Blackbaud leads to the connector's page, where the option to choose reads either "Connect for your team" or "Add for your team". Any prompts that appear afterward should be followed to complete the owner's setup of the Blackbaud connector.